# Before and after: removing the ORM round trip from a Python Claude API agent

A Python travel-booking agent on Claude Haiku 5.5 saved each turn as database rows and rebuilt `messages` from them for every request. Claude Haiku 5.5 uses preserved thinking, which checks each replayed `thinking` block against the conversation that preceded it, so a rebuilt history that differs from the original loses the reasoning after the difference or fails the request.

**Before**

```python
messages = [row.to_message() for row in session.turns]
```

The app's `to_message()` stripped text, reformatted numbers and skipped rows with `role: "system"`. Passing history through ORM objects, dataclasses or a "normalize" step is where interior whitespace, number formatting, key coercion and string-versus-block content shapes drift. The check forgives only a specific listed set of differences, so any other drift puts earlier reasoning at risk.

**After**

```python
messages = store.load_wire(conversation_id)   # exactly as last sent
messages.append({"role": "assistant", "content": received_content})

args = normalize(copy.deepcopy(tool_input))   # used only to run the tool
result = run_tool(args)
```

Here `store`, `normalize` and `run_tool` are the app's own helpers, and `tool_input` is the `tool_use.input` from the response.

**What changed**

- The store now holds the `messages` array as sent and the assistant content as received, and each request replays those bytes.
- Normalization works on a copy. The history echoes `tool_use.input` as the API produced it, and assistant text blocks go back untrimmed.
- Mid-conversation `role: "system"` messages are saved with the transcript and replayed unchanged. The fare-search sub-agent's transcript follows the same rule, because rewording such a message, rebuilding it from current state or deleting it is an edit wherever it happens.